**A user pasted a screenshot into what had been a text-only chat, and my cached conversation missed. Is that expected on the Claude API, and what else does this?**

Yes, that's expected. Going from no images to images present, or the reverse, invalidates the messages cache. Two request options behave the same way:

- Changing `tool_choice` invalidates the messages cache.
- Changing `disable_parallel_tool_use` invalidates the messages cache.

Prompt caching follows the order `tools`, `system`, `messages`, and an invalidation reaches its own level and whatever comes later. Messages is the last level in that hierarchy, so for these three changes it is the messages cache that you lose.